**`compliance_configuration_restricted` (Claude Tag API error)**

`compliance_configuration_restricted` is an error code that the Claude Tag API can return in `error.details.error_code`. It means that your organization can't make the change you requested. One example of a cause is that the organization uses zero data retention. The Claude Tag API lets your own systems set up Slack channels for Claude and change their settings; it is in beta and available on a Claude Enterprise plan.